**Our Claude agent eval runs in a sandbox with a system message, a few tools and a working directory. What should a leakage review cover?**

Label leakage means the expected answer, or a near-paraphrase of it, shows up somewhere the model can see. Review every such place:

- the prompt
- few-shot examples (the sample input and answer pairs shown to the model)
- the system message
- tool descriptions
- files the agent can read, which includes your working directory

Look for near-paraphrases as well as exact matches, since a reworded answer leaks too. Pay particular attention to how the few-shot examples were assembled. Copy-pasting them from the golden set, the collection of cases with their correct answers, is a common way for leakage to get in.